Suppose a Cowork user in a Claude Enterprise organization types "Find my calendar for tomorrow" and Claude calls an O365 MCP connector. The prompt waits for an allow or deny verdict from the organization's AI security server. So does the "Check calendar" tool call, provided **Validate tool calls** is on, and so does the tool result returning the meetings. The schedule that Claude finally sends back to the application goes unchecked, since responses aren't hooked today. Inference hooks is the feature that places these checkpoints.